Packing means placing several work items in one Claude API request, where the task allows it. Together with running independent tasks concurrently, it shortens a job whose finish time matters. Once both are in place, rate limits are what bound the job's duration. Packing also alters the input the model reads, since items now arrive together, so check quality item by item on an eval (a test set that scores the outputs) before adopting it.